`inferenceBedrockAwsCliPath` holds the absolute path to the `aws` executable in Claude Desktop on 3P with Amazon Bedrock, and leaving it unset makes the app look on PATH. With a named profile and this key unset, an app that can't find the AWS CLI can't run `aws sso login` for the user. It tells the user to install the AWS CLI and sign in again.